Pollen counts for an allergy-forecast widget come from one weather site that the developer chose months ago. His agent's environment uses restricted networking, and he has written the site's name into the tool settings. A colleague asks whether that single entry is the whole job.

It is half of it. In Claude Managed Agents, when the environment's `networking` is `limited` and a web tool of `agent_toolset_20260401` is enabled, sites known in advance belong in two places. One is `allowed_domains`, a web setting on the tool's entry in the toolset's `configs`. The other is the environment's `allowed_hosts`.

The developer therefore sets `enabled: true` on `web_fetch`, the tool that reads a URL, and keeps the weather site in its `allowed_domains`. He then adds the same site to `allowed_hosts` on the environment. `web_search` remains listed in `configs` with `enabled: false`, because the job involves no page discovery.